A competitor search needs a rule for when to stop. One ending is saturation, reached when further searches return only drugs already listed; finding new competitors means the search continues. The other ending comes when the search has spent its share of the budget defined in SKILL.md, and then the strategies left untried must be recorded in `anomaly_flags`. This two-part condition governs Phase 1, Enumeration, of asset-comps, a skill from Anthropic's anthropics/life-sciences GitHub repository.